**Just installed the Voila API plugin. Can I simply ask Claude questions in plain language, or is there a command too?**

Both routes work. Once the Voila API plugin from the Claude plugin marketplace is installed, you can ask Claude about any Voila API operation in ordinary words, for example "Show me how to authenticate with the Voila API". You can also invoke the plugin's skill directly with a slash command:

```
/voila-api
```

The listing presents the command as an additional option, so you do not have to type it before asking a question about shipments, tracking, webhooks or pricing. Either way, the plugin has to be installed first.